**With several `.claude/approvals.yml` files in one repo, which one decides for a given changed file?**

Claude Approvals works it out separately for each changed file. It starts in that file's directory and walks upward, and the deciding policy file is the first one it meets that satisfies all of these:

- It is enforcing rather than observing.
- It covers the changed file.
- It contains a rule with a `verdict` key that applies to that file.

For a change under `services/billing/api/`, Approvals would reach `services/billing/.claude/approvals.yml` before the root file. Should the billing file miss one of those conditions, the walk continues upward. Rules above the deciding file still count when they're marked `nested: inherit`, and a parent policy file can bypass the nearer one with `nested: bypass`.